**Someone told me Curative's contracting agent deals with only one provider at a time in each run. Is that true, and what does the agent actually cover?**

That is correct. Gwen, the provider-contracting agent at the health insurer Curative, handles a single provider in each run, mostly on Claude Opus, so nothing from other deals influences it. According to Anthropic's November 10, 2026 article, Gwen works a deal from initial outreach all the way to signature, and it takes both inbound and outbound leads.

It does not work alone. Smaller agents surround Gwen to review its rates, check its messages and answer its questions, and they escalate to humans when pricing is non-standard.